An admin who wants to add a developer to a role, or who is looking for somewhere to point SCIM provisioning, does that work in the identity provider rather than in the Claude apps gateway. Pre-created accounts, a user roster and a SCIM endpoint are all absent by design. Authorization happens request by request from the IdP token, whose `groups` claim is what the gateway checks its `managed` policies against, so the identity provider remains the place where people and their groups are kept.